The tool call test follows a matching fingerprint when a Claude Enterprise MCP tunnel switches to a certificate authority (CA) that setup added. Once an Owner confirms that the install's CA fingerprint matches, wait before testing: on Helm until no old pod is left, and on Docker Compose until each added host has the new server certificate. Then test the tunnel with a tool call. Research preview tunnels need release 3.0.0 or later.